**Why isn't `result.message.content` a string?**

*Ruby, Claude API Message Batches. I wanted to write each answer to a CSV cell, but `content` gives me a collection of objects. How do I reduce it to one string?*

A message's `content` is a list of content blocks, and each block has a `type`. For a result of type `:succeeded`, keep the blocks whose type is `:text`, take their `text`, and join them:

```ruby
result = entry.result
text = result.message.content.filter_map { |block| block.text if block.type == :text }.join
```

`filter_map` drops the blocks that fail the condition. The block type is compared with the Symbol `:text`. Before writing the cell, look at `result.message.stop_reason` too, since succeeded results include refused and cut-off replies.